**Is the beta header only for creating tunnels?**

*I'm writing a small HTTP client for MCP tunnels and figured read calls like listing could skip it.*

Set it once on the client, because every request to the Tunnels REST API (`/v1/tunnels`) on Claude Platform needs the same three headers, reads included:

```http
Authorization: Bearer <token>
anthropic-version: 2026-10-21
anthropic-beta: mcp-tunnels-2026-06-22
```

Here `<token>` is the access token exchanged through Workload Identity Federation (WIF), with the `workspace:manage_tunnels` scope. An Admin API key won't work in its place. If you have `mcp-tunnels-2026-05-19` in older code, that value belongs to the deprecated `/v1/organizations/tunnels` surface. MCP tunnels are in research preview, and these headers don't describe Claude Enterprise tunnels, which have their own credentials.